**Q: I'd rather build Claude's `ant` CLI from source with Go. I tried once and my shell couldn't find the command afterward. What's the right procedure?**

Start by checking your toolchain, because installing the `ant` CLI from source needs Go 1.26.11 or later. Then run:

```bash
go install github.com/anthropics/anthropic-cli/v2/cmd/ant@latest
```

The missing command is probably a `PATH` problem. `go install` writes the binary to `$(go env GOPATH)/bin`, and your shell finds `ant` by name only when that directory is on `PATH`. If it isn't listed there yet, add it:

```bash
export PATH="$PATH:$(go env GOPATH)/bin"
```

After that, `ant auth login` signs you in to the Claude API for local work.